**Code review: a coding helper built on the Claude API with the Anthropic Python SDK**

The submitted version sent a bare user question to Claude Opus 5.6 with no system prompt. The revised call reads:

```python
client = anthropic.Anthropic()

message = client.messages.create(
    model="claude-opus-5-6",
    max_tokens=1024,
    system="You are a helpful coding assistant specializing in Python.",
    messages=[
        {"role": "user", "content": "How do I sort a list of dictionaries by key?"}
    ],
)

print(message.content)
```

**Comment 1: the role was worth adding.** A role is a description of who Claude should act as. Setting one in the system prompt focuses behavior and tone on the use case. The role here is one sentence long, and that is already enough to make a difference.

**Comment 2: the placement is right.** The role text travels in the `system` parameter of `client.messages.create`, next to `model` and `max_tokens`. The `messages` list holds the user's question, and the reply is read from `message.content`.

**Comment 3: give reasons for any rules added later.** If this prompt gains formatting restrictions, state the motivation with each one. Current Claude models can generalize from an explanation, and knowing the goal helps them respond in a more targeted way.

**Comment 4: plan for a larger prompt.** The follow-up change will combine directions, background about the project, and the user's pasted code. Separate those with XML tags: `<instructions>` for the directions, `<context>` for the background, and `<input>` for the part that varies. One tag per content type lowers the chance of misinterpretation, and the benefit is greatest in prompts that mix these kinds of material.